**I ran the single agent loop kit's example with the fake model to save money. I can treat those scores as a rough baseline, right?**

No, you can't. In anthropics/single-agent-loop-kit, this setting runs the example offline:

```
KIT_MODEL=fake
```

The kit's CLAUDE.md describes its purpose as plumbing checks, and it says plainly of that mode, "Its scores mean nothing." A fake run is for checking that the example's parts are connected, so the numbers it produces shouldn't be used as a baseline or in a comparison. A run that calls a real model spends money, and CLAUDE.md has Claude state the size of such a run and get your yes before starting.